People join, people leave and the host can change while a bot sits in a Zoom meeting. The Zoom plugin's meeting-bots guide, in the anthropics/knowledge-work-plugins repository, gives each event its own callback: `onUserJoin`, `onUserLeft` and `onHostChangeNotification`. New arrivals come as a list of IDs; the bot resolves every one with `GetUserByUserID(userId)` and, where needed, subscribes to that person's video. All three callbacks belong to the Meeting SDK interface `IMeetingParticipantsCtrlEvent`.

```cpp
class MeetingParticipantsDelegate : public IMeetingParticipantsCtrlEvent {
public:
    void onUserLeft(IList<unsigned int>* lstUserID, const wchar_t* strUserList) override {
        // Participants left
    }

    void onHostChangeNotification(unsigned int userId) override {
        // Host changed
    }
};
```